A manufacturing software vendor has a feature in which Claude analyzes machine sensor logs by running scripts. Customers want to reach Claude through different cloud providers, and the engineers are sketching their own sandbox service in case the built-in one is missing somewhere.

The built-in option is the code execution tool, which lets Claude run Bash commands and work with files in a sandboxed container. It is offered on every model through the Messages API on four platforms: the Claude API, Claude Platform on AWS, Claude Models on Google Cloud (Anthropic managed), and Microsoft Foundry (hosted on Anthropic). For customers on any of those, a home-made sandbox is not needed for this feature. A Messages API request enables the tool with an entry in `tools`:

```json
{"type": "code_execution_20250825", "name": "code_execution"}
```

That version supplies Bash commands and file operations without a beta header.